**The 0.75 second pause removed in Claude Code 2.1.328**

A pause of 0.75 second used to follow most scripts in auto and bypass-permissions modes, and Claude Code 2.1.328 took it out. The same release cut token use by shortening tool descriptions, let scripts carry on past an edit that changes nothing, and began displaying a script's current command along with its output during the run. All four improvements belong to Code Mode, the Claude Code feature where scripts make the tool calls.